**Q: Our team notes say that when your `gh` token isn't SSO-authorized, `/install-github-app` shows "Admin permissions required". I got different wording. Are the notes wrong?**

They describe older releases. Before Claude Code v2.1.273, the `/install-github-app` wizard showed the `Admin permissions required` warning when the GitHub CLI token wasn't authorized for an organization that enforces SAML single sign-on. From v2.1.273 on, that condition produces `Single sign-on authorization needed`, which names the actual cause.

So on a version before v2.1.273, `Admin permissions required` can mean a missing single sign-on authorization. To fix that condition, run `gh auth refresh -h github.com -s repo,workflow`, authorize the organization when GitHub prompts, and run `/install-github-app` again.